The IAM actions for Claude Platform on AWS are specific to each API capability: a capability has particular actions that it requires. The reference at `https://platform.claude.com/docs/en/api/claude-platform-on-aws-iam-actions.md` lists the action names, the resource ARNs (identifiers of the resources involved) and example policies. An administrator can look up a capability there and copy the exact names into a policy.